`api_key_id` is the single path parameter of the Retrieve API Key endpoint in Anthropic's Admin API. It is a string holding the ID of the API key to look up, and it fills the last segment of `GET /v1/organizations/api_keys/{api_key_id}`. The endpoint also accepts an `anthropic-version` header, which is an optional string. Calling it requires an Admin API key.

```bash
curl https://api.anthropic.com/v1/organizations/api_keys/$API_KEY_ID \
    -H 'anthropic-version: 2026-10-21' \
    -H "Authorization: Bearer $ANTHROPIC_API_KEY"
```